**Is Claude for Outlook constantly scanning my Sent folder to copy my tone?**

No, learning your voice is opt-in and involves a single read. It happens if you say yes when Claude for Outlook asks during setup, or if you select "Learn my writing style" under Writing style in Settings and confirm. Claude then reads your recent sent mail once and writes a style guide, which lets drafts match your sentence length and formality register.

At no other time does Claude read sent mail in order to write the guide. That limit applies to the guide only: Claude can still read sent messages for other tasks, such as drafting a reply.